**Q: Does `ro` on a Claude Desktop workspace folder stop shell commands over SSH, or just file edits?**

It covers commands that Claude runs with its Bash tool, provided Claude Code's sandbox runs on the host. There, the sandbox keeps them from writing under an `allowedWorkspaceFolders` path whose `mode` is `ro` (Claude Desktop 2.31226.0 or later, Linux or macOS hosts). It has gaps:

* It may not stop commands in a folder listed through a symbolic link, so list each read-only folder by its real path and keep it outside writable entries.
* It doesn't cover commands listed in Claude Code's `sandbox.excludedCommands`.
* It doesn't cover a path that contains one of `* ? [ ] ( ) { } | +` or a double quote.